# Glossary of `ant apply` file terms

These terms apply to `ant apply` (`ant` CLI 1.30.0 or later), which creates and updates Claude API resources from files in a repository.

**Kind.** The sort of resource a file declares. During a directory walk, the first matching signal decides: a top-level `type` field, then the directory that directly holds the file (`agents/`, `environments/`, `memory_stores/`, `deployments/`, `vaults/`), then a name that begins with the kind, such as `environment_staging.md`. Vaults are never recognized by name.

**Path reference.** A relative path to another project file, written where the API expects an ID. It also works inside an object, where sibling keys survive. This deployment entry keeps `access`:

```yaml
resources:
  - path: ../memory_stores/review-notes.yaml
    access: read_write
```

**ID reference.** A literal `agent_...` or `skill_...` value, used for a resource that the files don't manage.

**Pass-through value.** Anything else in a reference position, for example `{type: anthropic, skill_id: xlsx}`. The API receives it unchanged.

**GitHub skill reference.** A URL of the form `https://github.com/<owner>/<repo>/tree/<branch>/<dir>`, which can point into Anthropic's open-source `anthropics/skills` repository. `ant apply` downloads the directory and uploads it. Private repositories require `GITHUB_TOKEN`.

**Commit pin.** A GitHub skill stays at the commit that was resolved, and it moves only when `ant apply` runs with `--upgrade`.

**Glob.** A wildcard path whose meaning depends on the field. Under `skills`, `../skills/*` references every matching skill and passes over non-skills like a README. Under an agent's `tools`, `./tools/*.json` inserts the contents of the matching files (YAML or JSON) at that place in the list. A path or glob with no match is an error.